A postdoc computing per-cell quality metrics on mouse liver samples gets zero percent mitochondrial counts for every cell. She had copied an uppercase gene prefix from a colleague's human project.

Mouse gene names use different capitalization. For mouse (Mus musculus), the scverse QC guidelines in the single-cell-rna-qc skill of Anthropic's bio-research plugin give these patterns:

```
Mitochondrial: mt-*
Ribosomal:     Rpl*, Rps*
Hemoglobin:    Hb* (but not Hbp1)
```

The mitochondrial prefix is lowercase, as in mt-Nd1 and mt-Co1. Ribosomal protein genes capitalize only the first letter, with Rpl for the large subunit and Rps for the small subunit. Hemoglobin genes begin with Hb, and Hbp1 is excluded from that group. After switching to `mt-`, she can measure mitochondrial percentage, which the guidelines use as a sign of stressed, apoptotic or lysed cells.